**Reviewing a loop that fetches members' instructions**

Four checks catch the errors in code that pages through the Claude Compliance API's beta, Enterprise-only user preferences list:

1. The page size stays at 100 or below (it is 20 when omitted); that is `limit`.
2. The continuation token goes back unedited, from `next_page` into `page`.
3. Filters stay identical on all requests, since different `include_unset` or `user_ids[]` values draw a 400 Bad Request.
4. The exit ignores result counts, because even a page with zero records may have a successor. The loop stops on `next_page` equal to `null`, when `has_more` is also `false`.